**How agent versions work in Claude Managed Agents**

An agent in Claude Managed Agents is a stored configuration (model, system prompt, tools, MCP servers and skills) that sessions reference by ID. Its configuration is versioned. Every `POST /v1/agents/{id}` call that actually alters the agent produces a new version, identified by a sequential integer. Numbering begins at 1 and goes up by one with each such update. If an update leaves everything as it was, the API adds nothing to the history and returns the current version.

Versions are immutable, and the history is append-only. Once version 2 exists, its contents stay fixed; a correction becomes version 3.

That permanence supports three practices:

- **Reproducibility.** A session can be tied to a configuration known to work, with a reference such as `{type: "agent", id, version: 3}`.
- **Safe iteration.** An update does not break sessions already running on the older version.
- **Rollback.** When a rewritten system prompt performs worse, new sessions can be pointed at the previous version while the regression is investigated.

Pinning is a choice made when the session is created. The agent reference there does not require `version`. Leaving it out, or passing only the ID string as in `agent="agent_abc123"`, selects whichever version is latest at the moment the session is created. Writing `{type: "agent", id, version: N}` selects version N regardless of what has been published since.